**A record for each execution**

Each time Lucía starts an agent deployment by hand for her museum's collections team, she types a line into a spreadsheet noting that she did so. She would like something from the API itself that stands for that one execution.

The Claude API's beta Run Deployment Now endpoint already hands this back. A request to `POST /v1/deployments/{deployment_id}/run` returns a `BetaManagedAgentsDeploymentRun` object: a persistent, append-only record of a single deployment execution. In Anthropic's example response it has an `id`, a `created_at` timestamp, the `deployment_id` and a `type` of `"deployment_run"`, which Lucía can copy in place of her typed notes.

The record has a limit. It notes whether session creation succeeded or failed, and it does not track the session's lifecycle afterward.